Defining tools, resources and prompts with MCP, the Model Context Protocol, is taught in a run of lessons on Claude Academy. The client side is covered too, with lessons on MCP clients, implementing a client, accessing resources and using prompts in the client, and one lesson is devoted to the server inspector. These lessons belong to the "Model Context Protocol" section of "Building with the Claude API".